Priya writes Rust for a freight company. Her chatbot gets a list of tools from a Model Context Protocol (MCP) server and must describe them to Claude. Some tools come with no explanatory text, and she does not want an empty entry for them in the request JSON.

The official Rust MCP client tutorial, which calls Anthropic's Messages API directly with `reqwest`, handles this with a `ToolDefinition` struct. It is a tool in the form the Messages API declares it, converted from an MCP tool:

```rust
#[derive(Serialize, Clone)]
struct ToolDefinition {
    name: String,
    #[serde(skip_serializing_if = "Option::is_none")]
    description: Option<String>,
    input_schema: Value,
}
```

`name` is always present, and `input_schema` stays a raw `serde_json::Value`. The serde attribute leaves `description` out of the serialized output whenever it is `None`, so Priya's undescribed tools are sent with only a name and a schema.